**What does the Descope plugin in the Claude marketplace actually cover?**

The Descope plugin is a set of authentication skills for Claude, listed in the Claude marketplace under the categories Engineering, APIs and Code. Its listing describes coverage of integrating Descope authentication, migrating to Descope from Auth0, Okta, WorkOS, Stytch, PingOne, Frontegg and FusionAuth, and working with Terraform. It also names FGA authorization schemas, security review, BYOS ("Bring Your Own Screen") custom UI, and Descope flows. In short, the skills address both getting onto Descope from one of those seven providers and building, reviewing or customizing authentication and authorization work.